**Choosing between Discord and GitHub Discussions for an MCP group**

A quick question for a Model Context Protocol (MCP) group, or a bit of coordination, goes to Discord, in `#{name}-wg` for a Working Group or `#{name}-ig` for an Interest Group. Replies there are best effort. A longer technical discussion belongs in GitHub Discussions, where the expectation is weekly triage. Groups may set up a dedicated discussion category, and the people leading them receive management and moderation roles. This division of purposes and response expectations is defined by SEP-2149 (MCP Group Governance and Charter Template; created 2025-01-15; Final).